**Q: If `client.completions.create()` is going away in `anthropic` 1.x for Python, can I at least keep importing the `Completion` type and the prompt constants for my test fixtures?**

No, they were removed together with the method. The `anthropic` Python SDK 1.x no longer has the `Completion` types, and it no longer has `anthropic.HUMAN_PROMPT` or `anthropic.AI_PROMPT`, the constants that marked turns in a Text Completions prompt string. Fixtures, annotations and helpers that use any of them have to be ported along with the calls, which move to `client.messages.create()`.

Include any code built on the `AnthropicBedrock` client in your search. Text Completions was removed from that client as well, so switching to it does not bring the old interface back in 1.x.